A hospital librarian is asked by colleagues what exactly Claude could do with medical literature if they connected it to PubMed. She wants a precise list of actions to pass along.

The marketplace listing of the PubMed connector for Claude names seven tools, the individual operations that the connector provides:

- `search_articles`
- `get_article_metadata`
- `find_related_articles`
- `lookup_article_by_citation`
- `convert_article_ids`
- `get_full_text_article`
- `get_copyright_status`

Four of them line up with the abilities in the connector's description: searching articles, retrieving metadata, finding related research and accessing full text, the last when the article is available in PubMed Central (PMC). The other three are named for looking up an article by its citation, converting article IDs and getting copyright status. She can send colleagues the list along with the address of the listing, claude.com/marketplace/plugins/pubmed-connector.